**Q: My understanding is that the security-guidance plugin raises warnings during editing in Claude Code. Correct?**

That is correct. security-guidance is an official Claude Code plugin for security awareness, and its key feature is that it warns about security issues when editing. The plugins reference of the claude-automation-recommender skill, part of the claude-code-setup plugin in the repository anthropics/claude-plugins-official, lists it under Learning & Guidance alongside explanatory-output-style and learning-output-style. The skill's quick reference maps the codebase signal "Security-sensitive code" to security-guidance, so it is the plugin recommended for that kind of project. Install it like this:

```bash
/plugin install security-guidance
```